A volunteer who runs registration for a youth football league needs to fill hundreds of fillable PDF forms by program, and she wants the fields to remain intact afterwards. For form filling, the pdf skill's reference in Anthropic's anthropics/skills repository says that pdf-lib maintains form structure better than most alternatives. pdf-lib is an MIT-licensed JavaScript library for creating and modifying PDF documents in any JavaScript environment. An existing PDF is loaded like this:

```javascript
import { PDFDocument } from 'pdf-lib';
import fs from 'fs';

const existingPdfBytes = fs.readFileSync('input.pdf');
const pdfDoc = await PDFDocument.load(existingPdfBytes);
```

The reference gives a second tip, which is to pre-validate form fields before processing. For the volunteer, this means checking the form fields first and running the fill across all the registrations only after that check.